**Q: If our Console Admin API key leaks, we delete it and the attacker is locked out of our Claude organization, right?**

Not necessarily, if **Allow API keys to perform sensitive actions** is on in the Claude Console. That setting lets API keys make sensitive Admin API requests, the ones that can change access, weaken protections, or move data. Someone holding your leaked Console Admin API key could use it to invite themselves as an admin. Deleting the key afterward wouldn't remove that person from the organization.

With the setting off, which is the default, no API key can send an invite at all, since invites are sensitive actions. You can see the setting's current state on the Security page at https://platform.claude.com/settings/security.